Everyone tells the owner of a garden shop that seeds are what sells in spring, and she is tired of advice that could apply to any store like hers. She wants recommendations that reflect what her own customers bought.

Two standing rules in the content-strategy skill of Anthropic's Small Business plugin address that complaint. First, the skill's sales brief is built from actual sales data, never from category assumptions, so a general belief about garden shops is not a basis for a recommendation. Second, the brief names specific products with specific numbers. Both rules stayed in place when Shopify and Stripe were added as data sources. Her sales data can come from a connected source such as Shopify or from a sales CSV, and the products on her brief appear by name with their figures.